`secret_store.mount`, `secret_store.namespace` and `secret_store.ca_cert_file` are optional settings that a self-hosted Claude Managed Agents server uses only with `secret_store.type: hashicorp_vault`. The mount is the path of the KV version 2 secrets engine, `secret` by default. The namespace is the Vault Enterprise namespace that holds both the mount and the login method. The CA file is the path of a PEM file with the certificate authority that signed Vault's certificate. Required alongside them are `secret_store.address`, Vault's `https://` URL, and a `secret_store.prefix` ending in `/`, which starts the name of every secret the server creates.